The session-level `stop_reason`, delivered on `session.status_idle`, is the value to check when detecting a budget pause in Claude Managed Agents. Thread-level values on `session.thread_status_idle` can differ from it. If a thread's final request crosses the spending cap and also completes its turn, the thread reports `end_turn`, while the session still reports `budget_reached`. Code that inspects only thread events would miss the pause in that case.